The **Add** button under **Claude's access** on a channel's page gives that one Slack channel more than the Claude Tag default. Claude Tag is Claude working in a team's Slack channels, on Team and Enterprise plans. The channel's page is opened from the **Channels** tab at `claude.ai/admin-settings/claude-tag`. After clicking **Add**, the admin picks what to add, such as **Connector**, **Domain**, or **Bundle**, where a bundle is a named set of connectors, repositories, domains, plugins, and instructions.